**One capital letter, different results on Mac and Windows**

Farah deploys the same Claude Desktop settings to Macs by plist and to PCs by registry. She had turned off end-user attribution long ago. After an October update it was on again on the Macs, while the PCs still honored her choice.

The difference is the letter case of the key. Claude Desktop v2.37337.1 (2026-10-13) made `enduserAttribution`, with a lowercase "u", an unrecognized key, with no deprecation notice. Its replacement is `endUserAttribution`, and until that key was set, end-user attribution was on. The Windows registry is the exception: names there ignore case, so the former name still read as `endUserAttribution`, which is why her PCs were unaffected.

Farah changes the plist to `endUserAttribution` with her earlier value and corrects the spelling in her other managed configuration copies.